**Java dev. How do I opt in to `code_execution_20260120`? I've been hunting for a beta header to add and can't find one.**

There isn't one to find: no beta header was required. `code_execution_20260120` is a version of the code execution tool on the Claude API, and you adopted it by setting the tool's `type` to that value:

```json
"type": "code_execution_20260120"
```

The Java SDK gained support for it on June 18, 2026, together with the Python, TypeScript, Go, Ruby, PHP and C# SDKs, seven in total. Check your model as well. This tool version was available on Claude Fable 5, Claude Mythos 5, Claude Opus 4.5 and newer, and Claude Sonnet 4.5 and newer.